**Counting tokens from TypeScript**

A token count comes from its own endpoint in Anthropic's API, POST /v1/messages/count_tokens, separate from the POST /v1/messages endpoint that creates a message. In the Anthropic TypeScript SDK the response to a count request is typed `MessageTokensCount`, not `Message`. The call that reaches this endpoint is `client.messages.countTokens`, given one parameters object.

```ts
// POST /v1/messages/count_tokens
client.messages.countTokens({ ...params })
```